**Q: Claude Tag Bundles: how do I list them, in what order, and is anything left out?**

Call List Bundles in Anthropic's beta API.

```
GET /v1/organizations/claude_tag/bundles
```

It returns the organization's Bundles, sorted newest first by `created_at`. There is one exclusion: a Bundle that Claude Tag manages for itself is not listed, so it will not appear in the response. To see what a listed Bundle grants, use the separate endpoints for its Plugins, GitHub repositories, credentials and domains, which are Get Bundle Plugins, Get Bundle Repositories, List Bundle Credentials and List Bundle Domains.